**My host has OpenSSL 1.1.1. Do I have to upgrade to 3.0 for `-copy_extensions` before signing my MCP tunnel's server certificate?**

No upgrade is needed. `-copy_extensions` exists only in OpenSSL 3.0 and later, so the manual Docker Compose install for MCP tunnels on Claude Platform (research preview) uses `-extfile`, which also works on OpenSSL 1.1.x:

```bash
openssl req -newkey rsa:2048 -nodes \
  -keyout data/tls.key -out /tmp/server.csr \
  -subj "/CN=${TUNNEL_DOMAIN}"
openssl x509 -req -in /tmp/server.csr \
  -CA data/ca.crt -CAkey data/ca.key -CAcreateserial \
  -out data/tls.crt -days 90 \
  -extfile data/tls.ext
```

The first command creates the key and signing request. The second has your CA sign a certificate valid for 90 days. Create `data/tls.ext` beforehand; it holds the server extensions, including the required `*.<tunnel-domain>` Subject Alternative Name.